Marisa runs a small catering business and had already watched several explainers on how chatbots are built. They were interesting, but when she opened an assistant to plan a menu for two hundred guests, she was no better at working with it than before. She wanted something aimed at the working relationship itself.

Claude Academy's course "AI Fluency: Framework & Foundations" suits that need. Its focus is developing meaningful collaboration between people and AI, rather than only teaching about AI as a technology. Marisa would practice the ideas by working directly with a language model as she goes through the lessons. The examples feature Claude, Anthropic's AI assistant, though any language model is acceptable, and the course activities require no paid subscription.